Fundraise Up for Organizations, a Claude marketplace plugin that connects an AI assistant to an organization's fundraising data, provides 24 tools. Of these, 21 have names that begin with `get_`, such as `get_campaign` and `get_donations`. The remaining three are search tools, named `search_campaigns`, `search_designations` and `search_subaccounts`.